**Submitted, approved, rejected: the event for each setup link step**

Credentials for Claude Tag can go through an approval flow: a person submits one by using a setup link in claude.ai. Each step leaves a distinct Activity Feed event.

| Step | Event |
| --- | --- |
| Submitted | `ccr_agent_proxy_provisioning_link_submitted` |
| Approved | `ccr_agent_proxy_provisioning_link_enabled` |
| Rejected | `ccr_agent_proxy_provisioning_credential_rejected` |

Nothing is recorded while the Compliance API is off or before it was first turned on. The related Claude Tag API is a beta, restricted to Claude Enterprise organizations.